The model name, token limit and conversation for a batched Claude request are not set directly on the request entry in C#; they are nested one level down. An entry in `BatchCreateParams.Requests` of the Anthropic C# SDK has two parts for the Message Batches API: an identifier that the caller picks, stored in `CustomID`, and the nested message settings, stored in `Params`.

```csharp
new()
{
    CustomID = "haiku-7",
    Params = new() { Model = "claude-opus-5-6", MaxTokens = 1024,
        Messages = [new UserMessageParam { Content = "Write a haiku about rain." }] },
}
```